# Runbook: a bulk project cleanup stalls (Compliance API)

Use this when a batch of `DELETE /v1/compliance/apps/projects/{project_id}` calls leaves some projects undeleted. Sort the failures by status and message.

**409 mentioning attached chats.** This is a classic project, with `is_coordinated` set to `false`.

1. Collect user IDs from List organization users, because the `project_ids[]` filter works only alongside at least one `user_ids[]` value.
2. Empty the project, then delete it:

```text
GET    /v1/compliance/apps/chats?user_ids[]={user_id}&project_ids[]={project_id}
DELETE /v1/compliance/apps/chats/{claude_chat_id}
DELETE /v1/compliance/apps/projects/{project_id}
```

Run the middle call once for each chat.

**409 mentioning sessions that this API cannot delete.** The project is in the new projects experience. It has over 5,000 sessions, a chat connected to the owner's computer, or a session beyond the endpoint's reach, such as a thread connected to that computer or a thread session that someone else owns or started.

1. Stop retrying. The response repeats until the cause is removed.
2. Record that this call deleted nothing. Sessions removed by an earlier request for the project do not come back.
3. If a thread is connected to the owner's computer, ask the owner to disconnect it in Claude, resolve the thread, or delete the thread. Resend the delete afterward.
4. Alternatively, ask the owner to delete the project in Claude. That is possible in most cases, though some sessions can remain.
5. If neither approach works, send the `request-id` response header to your Anthropic representative.

**429.** The shared 600-per-minute limit is one possible cause. Project and file deletes in the new projects experience can also exhaust a separate delete budget held by the parent organization. Remote session endpoints, the remote session list with `order_by=updated_at`, and Security posture have extra limits too. Wait for `retry-after`, then retry.